Priya builds a tutoring app on the Claude API. One evening she hits an error that she cannot explain, and she wonders whether Anthropic offers API users any help of its own or whether she has to work it out alone. It does: Anthropic currently maintains three main resources for the support and assistance of its API users.

Priya can also contact Anthropic's Support team if she needs to. One route is the Claude Help Center at support.claude.com, where she clicks the message icon in the bottom right. The other route is her Claude Console account, where she clicks her initials in the lower left corner and then "Get help."